Most scheduled jobs on a car wash chain's Linux host run under a restricted service account, and their output goes unread. The engineer is about to add the certificate refresh for the claude.ai link to that same list.

Two things need attention first. The daily renewal job for a Claude Enterprise MCP tunnel on Docker Compose must run as a user with access to Docker, and it should raise an alert when it fails. A scheduler such as cron is suitable. The job runs this command, with the real deployment path filled in:

```bash
cd /path/to/mcp-tunnel && docker compose run --rm -T setup renew-cert --output=dir:/data --renew-before=720h
```

It renews the proxy's 90-day server certificate when 30 days or less remain. The job is skipped only when the install uses your own server certificate.